The cold-start interview, run as `/law-student:cold-start-interview`, is the first-run setup of the law-student plugin in Anthropic's claude-for-legal repository. It sets the learning style, either drill-me or explain-to-me, and the student can switch that choice per session. Case briefs and outlines from the plugin follow the student's own format, so a student who already has outlines should point the cold-start interview at them.